A data engineer likes the standard shell and file tools for his agent, except that he wants to drop the text-search one and add his own warehouse query tool. He is looking for a configuration switch.

Ordinary array operations do the job. In the Anthropic TypeScript SDK, the beta `betaAgentToolset20260401(ctx)` from the Node-only module `@anthropic-ai/sdk/tools/agent-toolset/node` returns a plain array of `bash`, `read`, `write`, `edit`, `glob` and `grep`, where `ctx` is the session's context.

```ts
// remove
const fewer = betaAgentToolset20260401(ctx).filter((t) => t.name !== 'grep');

// extend with any BetaRunnableTool
const more = [...betaAgentToolset20260401(ctx), myCustomTool];
```

If he wants only one or two of the tools, the same module exports the individual factories `betaBashTool`, `betaReadTool`, `betaWriteTool`, `betaEditTool`, `betaGlobTool` and `betaGrepTool`. The toolset runs shell and file operations directly on the host, so it belongs inside a container or other isolation boundary that he controls.